# Troubleshooting: getting group-level spend data in Claude Enterprise

**Problem: the spend CSV shows members, but finance wants totals per group.**

The spend CSV in Claude Enterprise is organized per member. To turn it into a group view, join it to your organization's own group mapping, meaning the record of which member belongs to which group. Two other tools already handle groups:

- The Analytics API breaks both usage and cost down by group.
- The Skills view of the analytics dashboard has a group filter.

For a group view of anything that those two do not cover, use the CSV join.

**Problem: an automation needs to change a member's spend cap, and the Analytics API is the tool in hand.**

Two APIs have separate scopes. The Analytics API reads usage: it pulls usage and cost data programmatically into your own finance tooling for reconciliation and chargeback, and a Primary Owner generates its key. Setting per-member caps is the job of the Spend Limits API.

**Problem: the data points to an expensive default model, and it is unclear where to change it.**

Go to your organization settings. The default model lives there, as do the effort caps that limit which effort level a role can use.

**Problem: the team is unsure which tool the recurring review should use.**

The regular spend review runs off the analytics dashboard, which covers adoption and spend trends such as spend by model, top consumers and where usage is climbing. A one-off question that needs no report, for example "who spent the most this month, and on which model?", fits Analytics chat, which accepts questions in plain language.